Rule 2 of the funding-digest skill in the S&P Global plugin (anthropics/financial-services) states that subsidiaries have no funding rounds. Divisions or wholly-owned subsidiaries of larger companies return zero rounds because their capital events are tracked at the parent level. The skill's examples are DeepMind under Alphabet, GitHub under Microsoft and BeReal under Voodoo. Such companies show `"Operating Subsidiary"` in the `status` field from `get_info_from_identifiers`, known ones are also flagged with warnings in `references/sector-seeds.md`, and they are skipped for funding queries.